**Which GovTribe tools in Claude deal with federal contracts?**

Five of the tools in GovTribe's Claude marketplace listing share the `Search_Federal_Contract_` prefix:

- `Search_Federal_Contract_Opportunities`
- `Search_Federal_Contract_Awards`
- `Search_Federal_Contract_IDVs`
- `Search_Federal_Contract_Sub_Awards`
- `Search_Federal_Contract_Vehicles`

Each name ends with the kind of record the tool searches: opportunities, awards, IDVs, sub-awards or contract vehicles. GovTribe, an integration for searching U.S. government procurement and spending data from Claude, keeps these federal contract tools apart from its federal grant tools and from its state and local contract tools, which are listed under their own names.